To look for a Claude Code plugin without leaving Claude Desktop, be in a local session or an SSH session in the Code tab and click **+** beside the prompt box. The menu doesn't look the same for everyone. Some users get **Add plugins**, a single click. Others get **Plugins**, followed by **Browse plugins**, or by **Manage plugins** where no browse entry exists. Each route leads to the plugin browser.